Botify MCP, a plugin in the Claude marketplace on claude.com, includes five HTML tools among the 24 tools that it lists. Each has a name starting with `html_`: `html_code_executor`, `html_fetch`, `html_grep`, `html_pageworkers_preview` and `html_structured_data`. The listing gives these names without individual descriptions of what each tool does.